Two teams at Kwame's company both added a field called `build` to their Model Context Protocol (MCP) messages, and the values now collide. He proposes putting the company's web address in front: `example.com/build`.

MCP offers a convention for this. A valid key in the `_meta` field, where clients and servers attach additional metadata, consists of an optional prefix and a name. When a prefix is present, it MUST be a series of labels separated by dots and followed by a slash. Each label MUST begin with a letter and finish with a letter or digit, while the characters in between may be letters, digits or hyphens.

Implementations SHOULD write the prefix in reverse DNS notation, so `com.example/` is preferred over `example.com/`. Kwame gives each team its own label:

```text
com.example.web/build
com.example.data-2/build
```

A label such as `2data` or `data-` would be invalid.